A site reliability engineer named Tomás wrote a small script to check his organization's encryption key setup on the Claude API. He gave the HTTP call a 10-second client timeout, and now and then the script gave up before any answer arrived.

The explanation lies in what the Validate External Key endpoint does. On a call to `POST /v1/organizations/external_keys/{external_key_id}/validate`, Anthropic runs an encrypt/decrypt roundtrip against the configured key in the customer's KMS (key management service): it encrypts with that key and then decrypts. Anthropic waits as long as 30 seconds for the outcome of that roundtrip.

Tomás's 10-second limit can cut the request off while Anthropic is still waiting. Raising the client timeout above 30 seconds lets the script receive the answer, including a `failure` status when the roundtrip itself times out.